# Worked example: a non-designer plans a deck with Claude Design

Suppose an operations manager has been asked for a presentation deck. She has no design background, and her company has Claude Enterprise. Her planning can follow what Anthropic says on the page for its webinar "Getting Started with Claude Design".

Access comes first. Anthropic states that organizations with Claude Enterprise already have Claude Design, so her company has the product. Her lack of design training is also not an obstacle by Anthropic's account, since it says a person doesn't need to be a designer to build a polished, on-brand deck, one-pager or prototype.

Next she has to choose between Claude Design and a general chat tool. Decks are one of the four output types the webinar examines, alongside one-pagers, social graphics and mockups, and the session explains both where Claude Design beats a general chat tool and where it doesn't. Because the webinar is on demand, she can watch that part before she commits.

She then checks whether her company's design system has been imported into Claude Design, the one setup step that Anthropic says makes every output follow the company's brand guidelines.

Her last concern is the format of the finished deck. The webinar includes a live workflow running from an outline to a final export, with PowerPoint, Google Slides or the user's tool of choice as the destination. If her colleagues work in Google Slides, that is one of the named endpoints.